Most jobs at a screenplay-feedback service are short notes on a scene, but a few load entire drafts with revision history. Spending on Claude Haiku 5.5 jumps on days when those big jobs run.

Long context pricing explains the pattern. On Claude Haiku 5.5, a request whose prompt exceeds 100,000 tokens pays higher prices, and each request is priced by its own prompt length. In Anthropic's October 7, 2026 Claude Managed Agents run, 87 such requests, about 5% of the total, carried 73% of Claude Haiku 5.5's cost. Eight long-context tasks out of 79 held three quarters of it.

An average across all jobs hides this concentration. The developer can group requests by prompt length, total the cost of those over 100,000 tokens separately, and trim unneeded input there first, such as old draft versions that the task doesn't use.